The NumbersGame Ramp plugin, which lets accounting firms view clients' Ramp businesses in Claude, is read-only. Its Claude marketplace listing says it "never creates, approves, pays or changes anything in Ramp". Syncing also stays outside the plugin: Ramp's own accounting sync continues to do that work, while the plugin reads Ramp data and shows it next to the client's QuickBooks Online or Xero books.